Yesterday Lena, a product coordinator, linked Claude to her team's project management service. Today she is still copying ticket text into the chat by hand, unsure what the link actually gives her.

What she added is a Custom Connector to a remote MCP server, an internet-hosted server that exposes tools, prompts, and resources Claude can use on her behalf. With the connection established, she can use the server's tools in her conversations to automate tasks, access external data, or integrate with her existing workflows. To include the server's resources and prompts, she clicks "Add files, connectors, and more /" at the bottom-left of the message input, hovers over "Connectors", moves to the "Add to" entry for her server, and selects the items she wants. Which tools Claude may use depends on what she enables for that server under "Connectors" in Settings.